**Q: I'm building a dashboard that shows Zoom recordings for everybody, read-only. What does the admin read scope for recordings include?**

The classic OAuth scope for that is `recording:read:admin`, described as "View all user recordings". In the Zoom plugin's `classic-scopes.md` reference, found in Anthropic's `knowledge-work-plugins` repository, its seven associated APIs are Get a meeting transcript, List all recordings, Get meeting recording settings, Get registration questions, List recording registrants, List archived files, and Get archived file statistics. Its list is not a superset of the one for `recording:read`. Get meeting recordings and Get a meeting's archived files appear under `recording:read` but not under `recording:read:admin`.